Visual verification in the canva-creator skill (Anthropic's small-business plugin) has Claude look at each exported Canva design and reject four things: a generic landscape with clouds and green hills, which is Canva's default placeholder; solid gray rectangles where a photo belongs; lorem-ipsum or template-default text; and a subject that doesn't match the brief. After a rejection, Claude fixes the slot's `asset.id`, Canva's ID for the uploaded image, and regenerates only that candidate. If the second attempt fails too, the owner chooses whether to skip the candidate, swap in a simpler template for it, or try a different photo.